**Order of work: from charts to the finished initiation report**

The file `assets/report-template.md` sits in the initiating-coverage skill, inside the equity-research vertical plugin of Anthropic's GitHub repository `anthropics/financial-services`. Named the "Equity Research Initiation Report Template", it lays out the structure of a comprehensive equity research initiation report. It also fixes one point of sequence for Claude: chart images must exist before the Word document is created.

**Stage one: chart generation.** Claude uses Python, with matplotlib or plotly, to produce 20-30+ chart images as PNG or JPG files. One of them is the Page 1 chart, Figure 1, which plots the company's stock price as a line over 12-24 months alongside a benchmark comparison.

**Stage two: document creation.** With the images ready, Claude builds the Word report using the DOCX skill. Page 1 ends with a financial and valuation metrics table of nine rows. Six rows cover financial results: Revenue ($M), Revenue Growth (%), Gross Margin (%), EBITDA ($M), EBITDA Margin (%) and EPS ($). The other three are valuation multiples: P/E (x), EV/Revenue (x) and EV/EBITDA (x). EBITDA is earnings before interest, taxes, depreciation and amortization, EPS is earnings per share, P/E is price-to-earnings, and EV is enterprise value.

**Stage three: embedding.** The actual chart files from stage one are inserted into the Word document at appropriate locations within the text sections. Each chart must have a figure number and a source line, for example "Source: Company data, [Firm Name] estimates."